**Telling Claude which arguments a tool takes**

Suppose an application-run tool needs a vehicle's year as an integer, and the value is mandatory. On the Claude API, the developer adds the parameter to a `properties` map with its `type` and `description`, then lists its name under `required`. Both sit in an object marked `"type": "object"`, shown here in Python:

```python
"input_schema": {
    "type": "object",
    "properties": {
        "year": {
            "type": "integer",
            "description": "The year the vehicle was manufactured.",
        },
    },
    "required": ["year"],
},
```

That object is the `input_schema`, and together with `name` and `description` it forms a client-side tool definition.